**Q: I've built a few agent loops, and two things in riv2025-long-horizon-coding-agent-demo interest me: what keeps the agent moving through the work in order, and how does it know what CI/CD has actually deployed?**

ONBOARDING.md in Anthropic's archived riv2025-long-horizon-coding-agent-demo has a term for each. "Phase completion" is how the agent is incentivized: each phase has a clear deliverable that unlocks the next phase, as set out in `prompts/system_prompt.txt`. For the second question, the answer is `deploy-state`, an AWS SSM parameter. It bridges the CDK deployment, which runs in CI/CD, with the agent's awareness of what is deployed. After pushing its CDK stack, the agent polls `deploy-state` until `status=succeeded`.